**Watching for new ways into the organization**

Dmitri, a security engineer, wants a chat message whenever someone lets an outside system's tokens act as an account in his Anthropic organization. At present he relies on developers remembering to tell him.

He can poll the Claude API's compliance activities endpoint for the type `platform_federation_rule_created`:

```
GET /v1/compliance/activities?activity_types[]=platform_federation_rule_created
```

This activity records the creation of an OIDC federation rule. Such a rule allows tokens from a federation issuer, meaning a registered external identity provider, to authenticate as a service account, a user or an OAuth app.

The event has one gap that his alert should mention. Rules may additionally match on token claims or on a condition expression, and these are not included in the event. A new rule can therefore be narrower than its activity suggests, and Dmitri cannot judge from this event alone exactly which tokens it accepts.